**I've built plenty of integrations, and I'm sketching the architecture for our Claude Enterprise setup. Between Inference hooks and the Compliance API, who initiates the connection?**

They run in opposite directions. For Inference hooks, Anthropic is the caller: it sends an HTTPS `POST` carrying the conversation transcript to the endpoint of your AI security server, the service your organization or its security vendor operates, and your server replies with an allow or deny verdict. Once your organization generates its signing secret, each request is signed per the Standard Webhooks specification, so you can verify that it came from Anthropic.

For the Compliance API, you are the caller: your code makes requests to Anthropic's API to retrieve records for audit and export. Plan on building a server for the first and a client for the second.